# Worked example: a non-interactive run on Claude Code 2.1.274

An engineer runs Claude Code non-interactively with `--input-format stream-json`. Several MCP (Model Context Protocol) servers are configured and are slow to connect. She wants the first turn to start promptly and wants to trace each response afterward through OpenTelemetry. She sets three variables, replacing `<dir>` with a directory of her own:

```bash
CLAUDE_CODE_MCP_STARTUP_WAIT_MS=0
OTEL_LOG_RAW_API_BODIES=file:<dir>
OTEL_LOG_MANAGED_SETTINGS=1
```

**The first turn.** `CLAUDE_CODE_MCP_STARTUP_WAIT_MS`, new in 2.1.274, bounds how long the first non-interactive turn waits for connecting MCP servers. Her value of `0` tells it not to wait. Independently of that variable, 2.1.274 stopped `stream-json` sessions from holding the first turn for up to 2 seconds on still-connecting servers whose tools tool search defers. Those tools show up on a later turn.

**Tracing a response.** One response looks odd. The raw-body output now includes `index.jsonl`, and events carry `request_body_id` and `message.id`, so she can go from the response to the request file behind it and to the matching transcript message.

**Checking effort.** She opens the `claude_code.llm_request` trace span and reads `effort`, an attribute added in this release to match the `api_request` event.

**Checking settings.** Finally she reads the `claude_code.managed_settings_resolved` event, which lists managed-settings sources and policy helper state. Because she set `OTEL_LOG_MANAGED_SETTINGS=1`, redacted settings and digests are included too.